A developer looking for one organization's login and logout events might first add `organization_ids[]=...` to a call to `/v1/compliance/activities`. That filter has a side effect in Anthropic's Compliance API: activities that belong to an account are excluded from the result. To see sign-ins and sign-outs for the organization in the Activity Feed, the developer should make the call with a key restricted to that organization.